An administrator at a publishing company restricted phone access to Claude for her organization some time ago. She assumed the desktop app for Claude Duet was covered by the same switch, and then noticed editors using it on their Macs.

Claude Duet for Mac isn't governed by that control. The Mobile app restriction setting doesn't apply to it. The Mac app follows the organization's Claude Duet setting instead.

To decide whether staff can use the Mac app, she looks at whether Claude Duet is on for the organization. On Team and Enterprise plans, it must be on for members to use Claude Duet for Mac, which is available on Team plans and on Enterprise plans in the private beta.